**We tested on Claude Fable 5.1 and want to ship on `claude-mythos-5-1`. Same model, so no surprises?**

Almost. Claude Mythos 5.1 matches Claude Fable 5.1 in capabilities, limits, per-token pricing and API behavior, with one exception. The history-editing check (editing earlier turns invalidates thinking blocks) is enforced by default for Claude Mythos 5.1 on the Claude API, Vertex and Foundry. On Claude Fable 5.1, edited history might or might not get a 400, so your tests may have missed it.

Availability is narrower too. Claude Mythos 5.1 is offered only to verified organizations and is not offered on Claude Platform on AWS.

For new work, prefer `claude-mythos-5-2` where your organization has access, and `claude-fable-5-2` otherwise.